**Forcing `X-Api-Key` on every PHP request, beta ones included**

*We use `$client->beta` endpoints heavily, and the gateway insists on `X-Api-Key`. What setup covers all calls?*

Use a middleware. The Anthropic PHP SDK for Claude API version `2026-10-21` sends the key as `Authorization: Bearer <key>`, and this closure removes that header, adds `X-Api-Key`, and hands the request to `$next`:

```php
use Anthropic\Client;
use Psr\Http\Message\RequestInterface;
use Psr\Http\Message\ResponseInterface;

$sendXApiKey = fn (RequestInterface $request, callable $next): ResponseInterface => $next(
    $request->withoutHeader('Authorization')->withHeader('X-Api-Key', $apiKey)
);

$client = new Client(apiKey: $apiKey, requestOptions: ['middleware' => [$sendXApiKey]]);
```

Avoid the client's `extraHeaders` for this job. When a request has `extraHeaders` of its own, they replace the client's, and every endpoint under `$client->beta` that needs a beta header has its own. Your `X-Api-Key` would be missing from exactly those calls.